**My Zoom web SDK video won't go above 360p no matter what I try. What am I missing?**

Two causes are listed for that symptom in the Zoom plugin's HD video resolution guide. One is a container that is too small, and the fix is to resize it to at least 1280×720. The other is missing headers for SharedArrayBuffer, a browser feature without which the maximum sending resolution is 360p. To fix that, add the COOP and COEP (cross-origin isolation) headers on your server:

```
Cross-Origin-Opener-Policy: same-origin
Cross-Origin-Embedder-Policy: require-corp
```

Both causes look the same on screen, so measure the rendered container and inspect the server's headers as separate checks.